**Two documents with "system" in the name**

Anthropic publishes both a system prompt and a system card for Claude Opus 5.5, the legacy Opus model released on September 22, 2026. The shared first word invites confusion, yet the two are separate documents with separate subjects and separate homes.

The first shows a prompt. When Claude Opus 5.5 runs on claude.ai and in the Claude apps, it uses a system prompt, and Anthropic makes that prompt public. It appears among the Claude Platform release notes, at https://platform.claude.com/docs/en/release-notes/system-prompts/claude-opus-5-5. Its stated scope is claude.ai and the Claude apps, so a reader should cite it as a description of those surfaces.

The second is a report about the model. The Claude Opus 5.5 system card records the safety evaluations for the model and the decisions about its deployment. It is hosted on Anthropic's main site, at https://www.anthropic.com/claude-opus-5-5-system-card.

The addresses themselves help to tell the two apart. A URL on platform.claude.com that passes through `release-notes/system-prompts` leads to the prompt, and a URL on www.anthropic.com that ends in `system-card` leads to the evaluations.

Consider two readers. A product designer who uses Claude Opus 5.5 on claude.ai wonders what prompt the model has been given there, and the release notes page answers her. A researcher writing a survey of how models are tested for safety wants to cite what was evaluated for Claude Opus 5.5 and what was decided about deploying it, and the system card is his citation. If the researcher cited the system prompt page, he would be pointing at prompt text for a claim about evaluations.